Extended, the second event that Anthropic added to its Code with Claude developer series, is just for independent developers and early-stage founders. Its program has three parts: founder stories, builder deep-dives, and laptops-open workshops from Anthropic's Applied AI team. The main Code with Claude event addresses a different description of audience, namely software developers, engineers, and technical leaders building with AI.